**From "caching broke" to "it broke here"**

A drop in `cache_read_input_tokens`, the count of tokens served from cache, tells a Claude API developer that the cached prefix stopped matching, but it gives no location. The location comes from comparing one request with the next. You can do that on your side by saving the JSON bodies and diffing them. You can also have the server do it and skip the logging, provided your platform supports the opt-in feature named cache diagnostics.